An IT administrator at a logistics firm routes every developer's Claude Code traffic through the company's own endpoint, configured centrally so that nobody edits it on a laptop. One morning a developer reports a pause before the first answer, and another sees a session halt with an error.

Both symptoms match how Claude Code 2.1.359, released January 5, 2027, changed the handling of server-managed settings. From that version, the first request waited up to 30 seconds for server-managed settings that set `ANTHROPIC_BASE_URL`, `ANTHROPIC_API_KEY`, `ANTHROPIC_AUTH_TOKEN` or a cloud provider. The same release made sessions stop with an error until the settings load, when those settings set `ANTHROPIC_BASE_URL`, a cloud provider or an API key.

The administrator can have each developer run `claude --version` to see whether the installed version includes this change. The thing to investigate is whether the server-managed settings are loading.